Public internet access for sandboxes covers more than outside websites. In the documented Kubernetes install of self-hosted Claude Managed Agents, it can also include the cluster's own API endpoint, whose address is usually public. To close that path on Google Kubernetes Engine (GKE), first look up the address by running `gcloud container clusters describe my-cluster --format 'value(endpoint)'` with your cluster's name. Then, when you install the sandboxes, enter the address under `egress.clusterCIDRs`:

```yaml
egress:
  clusterCIDRs:
    - 203.0.113.10/32   # the cluster's API endpoint
```